Suppose a job must analyze data in a spreadsheet and then turn the results into slides. On the Claude API, that calls for two Agent Skills in the same request: Excel and PowerPoint. The same reasoning applies to writing a Word report and exporting it as a PDF, or to running your own domain logic and producing a document from it. The opposite habit, attaching extra Skills that never get used, affects performance and is best avoided.